**Q: Once a batch of annotations is on the page, what happens next, and how do I get my marked-up file?**

Three steps remain in the default workflow of `/pdf-viewer:annotate`, a command of the PDF Viewer plugin in Anthropic's anthropics/knowledge-work-plugins repository. In Review, Claude is told to show you the screenshot of the affected page and ask whether you want edits. In Iterate, it moves on to the next section of the document and repeats the process. In Finish, at the end of the session, it reminds you that you can download the annotated PDF from the viewer toolbar. That toolbar is where you export your annotated copy.